Kenji, a platform engineer, has filled in the name and description of his Claude Code agent from the JSON that Claude generated. The JSON says nothing about a model, a color or which tools the agent may use, and he wants to limit the tools.

Those settings appear in the agent file's frontmatter, the block between the `---` lines, as shown in the AI-Assisted Agent Generation Template of Anthropic's plugin-dev plugin:

```markdown
model: inherit
color: [choose: blue/cyan/green/yellow/magenta/red]
tools: ["Read", "Write", "Grep"]  # Optional: restrict tools
```

The template sets `model` to `inherit`. For `color`, Kenji chooses one of six values: blue, cyan, green, yellow, magenta or red. The `tools` array is optional and restricts the agent's tools, so it is the line he needs. The list can differ by agent: the template's sample code reviewer uses `["Read", "Grep", "Glob"]`.